Priya builds a multiplayer training simulation in Unity and wants to add live video between participants. A teammate has handed her a zip file, and she wants to confirm it is the right download and know what she should find inside it.

The video-sdk skill in the partner-built Zoom plugin for Claude, kept in the anthropics/knowledge-work-plugins repository, has a Unity versioning and compatibility reference that identifies the package. It lists the Zoom Video SDK Unity wrapper, the layer that brings the SDK to Unity, as `unity-zoom-video-sdk-0.0.2-beta.zip`. That archive contains the wrapper bundle `ZoomVideoSDK.unitypackage`.

Priya can compare her file name with `unity-zoom-video-sdk-0.0.2-beta.zip`, then open the archive and look for `ZoomVideoSDK.unitypackage`. If both names match, she holds the package that the reference describes, whose release label is `0.0.2-beta`.